**Q: I'm trying an MCP SDK beta and can't tell what's finished. Where do I see what works, what's missing, and who to tell about bugs?**

Check two places. The release notes for a Model Context Protocol SDK beta identify the specification release that the beta targets, the functionality that is available, the known gaps, and where to report feedback.

For a view across SDKs, look at the public SDK readiness summary. SDK maintainers work with the MCP release managers to keep it up to date with SDK versions, conformance results, gaps, owners, and expected resolution dates. The readiness summary is also among the items published with the specification release.